A mobile developer sits down to fix a crash before a release, and his coding assistant asks him to sign in for the third time that morning. Sometimes the sign-in fails outright.

For repeated authentication prompts or login failures in Claude Code, the troubleshooting guide in Anthropic's anthropics/claude-code-monitoring-guide repository starts by forcing a clean logout and login. He logs out, closes the terminal, opens a new one and starts Claude Code again:

```bash
claude /logout
# Close terminal
# Open new terminal
claude
```

If the problem persists after that, the guide's second step is to clear the auth data by deleting the `auth.json` file and launching Claude Code once more:

```bash
rm -rf ~/.config/claude-code/auth.json
claude
```

The order matters in the guide: removing `~/.config/claude-code/auth.json` is the fallback, used only when the clean logout has not solved it.